`r.read()` is the 1.x replacement for `r.content` on a sync `.with_raw_response` result in the `anthropic` Python SDK. It is one of two breaking edits for synchronous code, the other being `r.text` to `r.text()`. Both members were attributes on the 0.x `LegacyAPIResponse` and are method calls on the 1.x `APIResponse`. A sync `r.parse()` call is left untouched.

```python
# 0.x          # 1.x sync
r.text         # r.text()
r.content      # r.read()
r.parse()      # r.parse()
```